A product designer who codes has been asked to restyle a finance chat prototype so it matches her startup's look, including its charts. Before accepting the deadline she wants to know which libraries sit behind the screens. The prototype is the Claude Financial Data Analyst from Anthropic's claude-quickstarts repository.

Its frontend, the part users see in the browser, is built with Next.js 14, React, TailwindCSS and Shadcn/ui components. Two more libraries have specific jobs. Recharts handles data visualization, so it is the library to know when working on the charts. PDF.js handles PDF processing, which connects to the app's support for uploading PDF documents that contain text. With those six names she can compare the stack against her own experience and estimate the work, paying most attention to Recharts for the chart restyling.